**Balancing batch sizes by subsampling**

Equal batch sizes can be produced by finding the smallest batch, drawing that many cells at random from every batch with `replace=False`, and combining the samples with `sc.concat`. The counts per batch come from `adata.obs['batch'].value_counts()`, which is worth checking first to see how uneven the data is. This procedure answers clusters filled mostly by a single batch, a symptom of unbalanced batch sizes or incomplete integration. It appears under "One batch dominates clusters" in the scvi-tools troubleshooting guide of Anthropic's Bio-Research plugin, in anthropics/knowledge-work-plugins.